Traffic captures from a Go backend for a bird-sighting app show something odd after an SDK upgrade. The species-description worker now sends its Claude key in `Authorization`, while the caption worker, configured through `foundry.ClientConfig`, still sends `X-Api-Key`. The developer suspects a half-finished deploy.

Both workers are behaving correctly for the Go Anthropic SDK release that uses API version `2026-10-21`. Keys supplied through `option.WithAPIKey`, the `ANTHROPIC_API_KEY` environment variable, or `APIKey` in `aws.ClientConfig` (or `ANTHROPIC_AWS_API_KEY`) move to `Authorization: Bearer <key>`. A key in the `APIKey` field of `foundry.ClientConfig`, or in `ANTHROPIC_FOUNDRY_API_KEY`, still goes out as `X-Api-Key`. `APIKey` in `bedrock.MantleClientConfig` was a bearer token before this release, so nothing changes there.

No redeploy is needed. The remaining work is to update any proxy, middleware, log filter or test stub that reads `X-Api-Key` on requests from the clients that switched.